Stripping thinking means removing earlier thinking blocks from a Claude API conversation, and a harness (the code that assembles each request) may do it to recover from a preserved-thinking 400. The recovery holds only when the strip is deterministic and recorded, so that every later request omits the same blocks. A strip applied to one outgoing request and then forgotten changes nothing in the stored history. The next turn re-sends the refused blocks, the API refuses them again, and each remaining turn of that conversation fails in the same way.